Suppose an agent is building a DCF model in `.xlsx` against a rubric, and the calling application needs to show how grading went. Claude Managed Agents (beta) calls such a rubric-graded task an outcome and offers two routes to its status. An application that already consumes the session's events can watch for the one the grader emits after finishing an iteration, `span.outcome_evaluation_end`. An application that prefers periodic checks can poll the session instead and look at its `outcome_evaluations` field.